**Two kubeadm clusters, one issuer URL**

Clusters built with kubeadm typically use `https://kubernetes.default.svc.cluster.local` as their issuer, so a production cluster and a test cluster can present identical URLs when authenticating to the Claude API. The URL alone then does not tell them apart. In Workload Identity Federation (WIF), the operator fetches each cluster's keys with `kubectl get --raw /openid/v1/jwks` and registers the two key sets separately. The result is one inline-JWKS federation issuer per cluster, with each federation rule bound only to the issuer of its own cluster.